An insurance quoting service has pinned the same Anthropic library version for months. A new teammate is adding a Claude Managed Agents session to it and wants to walk through the agent's live events with an ordinary for-each loop, but is unsure whether the pinned dependency allows that.

The version number decides it. Iterating a Managed Agents event stream directly, as `for (var event : stream)`, requires Anthropic Java SDK 3.3.0 or later. If the project's `anthropic-java` artifact is older, upgrade it first. Version 3.24.0 meets the requirement:

```xml
<dependency>
    <groupId>com.anthropic</groupId>
    <artifactId>anthropic-java</artifactId>
    <version>3.24.0</version>
</dependency>
```

On such a version, the object returned by `streamStreaming`, the method under `client.beta()` that opens a session's server-sent event stream, goes straight into the loop:

```java
try (var stream = client.beta().sessions().events().streamStreaming(session.id())) {
    for (var event : stream) {
        if (event.isSessionStatusTerminated()) break;
    }
}
```